A value of `false` in the `x-should-retry` header stops a retry even when a Compliance API failure is of the transient kind. Without that signal, transient failures are retried with exponential backoff. Exceptions apply to Security posture errors, to a delete that was not run, and to local sessions (those that run on users' machines) being temporarily unavailable. The status codes covered by this rule are 502, 503, 504 and 529.